**Documents to have in hand at the end**

Kwame's agency is finishing a video product for a language-learning client and will soon pass it to the client's own engineers. The apps use the Zoom Video SDK on Android, iOS, macOS, and Unity, and he wants to know which written materials should accompany the code.

The output checklist in "Native Video SDK Multi-Platform Delivery", a guide in the Zoom plugin for Claude from Anthropic's knowledge-work-plugins repository, gives four deliverables:

1. A shared auth/token contract spec.
2. Platform-specific session lifecycle docs.
3. An upgrade runbook with a rollback plan.
4. A known incompatibility matrix.

The token contract spec is shared by all platforms, whereas the lifecycle docs are written per platform. Together the four items match the guide's goal of keeping token auth, session behavior, and upgrade policies aligned while one product experience ships on all four targets.